A team building a spreadsheet-formula helper wrote a system prompt telling Claude to reason through each problem before replying. They developed it on `claude-opus-5-6`, and now they want to run it on another Claude 4.6 or later model where that reasoning step doesn't happen unless requested.

The feature is thinking in the Claude Messages API, and its default varies by model. `claude-opus-5-6` has thinking on by default, so their original requests needed no setting. For a Claude 4.6 or later model with thinking off by default, the request must send `thinking: {"type": "adaptive"}`. In Python, with `model_id` holding that model's ID:

```python
message = anthropic.Anthropic().messages.create(
    model=model_id,
    max_tokens=1024,
    thinking={"type": "adaptive"},
    messages=[{"role": "user", "content": "Write a formula that sums column B by month."}],
)
```

Thinking tokens count toward `max_tokens`, so the limit needs room for them.